**The `server` block for the Files API on Kubernetes**

The `server` block of the server values file takes both settings that the preview Files API needs in self-hosted Claude Managed Agents on Kubernetes: the file store under `config.files.store` and 1 GiB more memory under `resources`. The values below begin from the chart's default memory and select Azure Blob Storage.

```yaml
server:
  resources:
    requests: {memory: 2560Mi}
    limits: {memory: 7Gi}
  config:
    files:
      store:
        backend: azure
        azure: {account: acmecmafiles, container: files}
```